`[SESSION_LIMIT]` is a setup error in Claude Desktop SSH remote sessions, shown as `<host> allows too few SSH sessions per connection`. The fix is on the remote host: raise `MaxSessions` in its `sshd_config`, for example to 10, which is OpenSSH's default, and reload the SSH server. If the host must keep its limit, use the OpenSSH client on the device that runs Claude Desktop.